An engineer automating Medicaid policy downloads finds that his curl scripts, which fetch pages from the command line, get nowhere in Georgia, Colorado and Minnesota. The state Medicaid policy checklist in the fraud-detection skill of Anthropic's anthropics/healthcare repository marks all three as needing a browser, each for a different reason.

Georgia's GAMMIS portal keeps about 70 Part II manuals behind a category select and per-row `__doPostBack` downloads, so there are no static URLs to request. Colorado's HCPF billing manuals are HTML pages, about 40 slugs, rather than PDFs, and curl gets 403 errors across the whole site. Minnesota's MHCP Provider Manual is HTML only, about 55 sections with no PDFs, and a Radware bot manager blocks curl.